**My `UserPromptSubmit` hook spawns background subagents, and the thing never stops. I assumed the hook fires only when a person sends a prompt. (Claude Agent SDK)**

The hook also runs again when a background subagent reports back. If it spawns more subagents on that run, they report back too, and the loop can continue forever.

Put a cap on it. Keep a shared variable that counts how many times the hook has spawned subagents, and stop spawning once the count reaches your limit. Reset the count when your app sends the user's next prompt. Handle any other case that reruns the hook as well, such as the hook calling `query()` with options that register that same hook.